`reply.id` and `reply.content` are the two values saved from a good reply when you run a message thread by hand (beta, the Claude Messages API feature that briefly stores a conversation). The Python bookkeeping comes after a successful reply that wasn't refused:

```python
history.extend(new_messages)
history.append({"role": "assistant", "content": reply.content})
previous_id = reply.id
```

The id becomes `previous_message_id` on the next continue request, and the content joins `history`, your own copy of the conversation, after the messages you just sent. If the turn fails, these lines never run and the copy stays as it was.